One venue's availability service times out, and a wedding-planning agent stops responding altogether, although the caterer and florist lookups would have worked. The TypeScript client uses the simple streaming loop for Claude Managed Agents custom tools (tools that the client runs), and that loop stops on a tool error or a failed send.

Anthropic's reference custom tool loop (`@anthropic-ai/sdk` 1.19.0 or later) answers calls side by side, catches tool errors so that it can still send a result, and retries failed sends. It builds on a beta sessions client with extra retries:

```typescript
const sessions = client.withOptions({ maxRetries: 10 }).beta.sessions;
```

When a send still fails with a 5xx, 408, 409 or 429 status, the loop waits 10 seconds and tries again. A 401 or 403 is thrown. Other statuses below 500 are logged and dropped, because a retry can't change them; an archived session is one example.